**Q: Can one federated Claude API token cover several workspaces?**

No. In Workload Identity Federation, each token is scoped to exactly one workspace. Which one depends on the federation rule, the resource that maps your identity provider's JWT to a service account:

- If the rule is enabled for one workspace, the token is scoped to that workspace.
- If the rule is enabled for all workspaces or for more than one, the token exchange request must set `workspace_id` to one of them. Without it, the exchange fails.

There is a second failure condition to check. The exchange also fails when the service account isn't a member of the token's workspace. Service accounts belong to the organization's default workspace from the start, and they must be added as members of any other.